**Setting alert timers for Access Transparency log monitoring. How long do I wait before paging a human?**

Three thresholds apply to the transparency log, which is in beta:

- **24 hours pending.** An event is pending while its index lies beyond the latest published checkpoint, the log's signed statement of its contents. If it is still pending 24 hours after `axt-verify`, Anthropic's verifier, first saw it in `run`, it fails with exit status `1`.
- **One day without a proof.** An inclusion proof still unavailable a day after the event was served is an anomaly to escalate.
- **More than a few days of `404`.** Escalate if the log endpoints still return `404` that long after the Activity Feed first shows an Access Transparency event, whether or not it carries `transparency_log_leaf_index`.